**Tool records that arrive without text**

Two kinds of tool record can reach your OpenTelemetry collector with their text absent when devices run Claude Desktop on third-party (3P) at version 20.24353.0 or later. The first is Claude's save to a project's memory made from that project's chat. The second is the output of Claude's tools for reading other chats and sessions, which loses its text when model responses aren't being captured. The omission doesn't keep that text out of the export entirely, since other events may contain it. Both cases are exceptions to content capture, configured with `otlpContentCapture`.